acceptEdits is a Claude Code permission mode, one of the settings that control how much Claude may do without asking. In acceptEdits, file edits go through with no prompt, and so do common filesystem Bash commands such as `mkdir`, `mv` and `cp`. The mode has a limit: Claude still checks with you before running any other shell command. Press Shift+Tab to cycle to it.